Watching the logs of his documentation agent, Kwame sees five file reads finish almost together, while three edits requested in another turn go one after the other. He suspects a bug in his event loop.

The pattern is how the Claude Agent SDK schedules work, in Python and TypeScript alike. A turn is one pass through the agent loop, and Claude can request several tool calls in a single turn. Whether they run concurrently or sequentially depends on the tool. Read-only tools can run concurrently: `Read`, `Glob`, `Grep` and MCP tools that are marked as read-only are examples. Tools that modify state, like `Edit`, `Write` and `Bash`, run sequentially to avoid conflicts. Kwame's five `Read` calls were free to overlap, and his three `Edit` calls were queued on purpose so that they would not collide.